# Code review: logging in a TypeScript MCP server

The change under review adds a tool to a Model Context Protocol (MCP) server written in TypeScript. The author notes that the server runs over stdio today and may later move to the Streamable HTTP transport.

```typescript
import { McpServer } from "@modelcontextprotocol/server";
import { z } from "zod";

const server = new McpServer({ name: "reports", version: "1.0.0" });

server.registerTool(
  "fetch_report",
  {
    description: "Fetch a report by id.",
    inputSchema: z.object({ reportId: z.string() }),
  },
  async ({ reportId }) => {
    console.error(`Fetching report ${reportId}`);
    return {
      content: [{ type: "text", text: `Report ${reportId} is ready.` }],
    };
  },
);
```

**Comment 1, on `console.error`: keep it.** The message reports routine progress, yet `console.error` is the right call because it writes to stderr (standard error). On stdio the host application picks up stderr automatically, while log output on stdout would interfere with protocol operation.

**Comment 2, on coverage: extend it.** The handler logs tool execution and nothing else. Whatever the transport, a server should also record its startup steps, resource access, error conditions and performance metrics as it runs.

**Comment 3, on the planned move: prepare for it.** Once the server uses Streamable HTTP, the client no longer captures stderr, so this line will not reach the client. The team will need its own server-side log aggregation or OpenTelemetry. For looking at requests and SSE streams, standard HTTP tooling applies: curl, or the browser DevTools Network panel.